# Worked example: trying voice dictation in quick entry, then backing out

Maya uses Claude Desktop on a Mac running macOS 14, the minimum version for voice dictation. She has enabled both shortcuts of quick entry, the feature that reaches Claude from any app: the quick access shortcut (double-tap Option) for typed messages and the voice shortcut (Caps Lock) for spoken ones.

While brainstorming a talk outline, she presses Caps Lock and speaks. Her sentences are converted to text on screen as she says them. She presses Caps Lock again, reviews the transcription, and clicks the arrow. Claude gets the transcribed words as part of her message, handled like any other text input. Dictation needed the macOS Speech recognition permission, found in System Settings > Privacy & Security.

A week later, Maya finds she wants Caps Lock back for ordinary typing. She wonders whether that means giving up quick entry altogether. It doesn't: the two shortcuts can be switched off independently, so the voice shortcut, the quick access shortcut, or both can go.

She opens **Settings > Desktop app**, where quick entry shortcuts can be disabled at any time. A colleague with the older Settings layout would find the same controls in **Settings > System**, under **This computer**. In the dropdown beside **Voice shortcut**, she disables the shortcut and leaves **Quick access shortcut** untouched. Caps Lock works normally again, and double-tapping Option still opens the Claude text box.